The original upload behind a file mounted in Claude Managed Agents has no tie to the session's lifetime. It stays until you delete it with `files.delete(uploaded.id)`, where `uploaded` is the result of `client.beta.files.upload({ file })` in the TypeScript SDK. The other copy behaves differently. Session creation makes a session-scoped copy for the mount, and that copy is garbage-collected together with the session.